# What reaches the device when Claude Desktop resumes a saved SSH session

On Amazon Bedrock, Claude Desktop 6.28899.6 or later can continue a Claude Code session that is saved on a Linux or macOS SSH host. The user types `/resume` in a new session on that host, and data then moves in four stages.

**Listing.** Claude Desktop begins with `claude auth status` on the host, a command that opens no session. From version 7.37095.0, it skips sessions that it already has for this host and checks as many as 60 of the folder's other session files, newest first. Each file that passes the Amazon Bedrock check sends its first 64 KiB and its last 64 KiB to the device. The folder's other session files send only their name, project folder name, size, and time. Names, sizes, and times arrive for up to the folder's 200 newest session files, or more when the folder's path on the host exceeds 200 characters, and for up to 20 per worktree of the folder.

**Selecting.** Before the user has sent anything, the entire conversation is copied to Claude Code's store on the device, as for every SSH session. Its subagent files come along, and so does every `agent-*.jsonl` file in the same project folder, which Claude Desktop doesn't check.

**Sending.** From the first message, the Claude Code engine on the host sends the earlier conversation to Amazon Bedrock, tool results included.

**Following.** The copy tracks the host's file, so turns that someone adds later in a terminal also arrive, unchecked. Any other Claude Code session on the device, in Claude Desktop or a terminal, can read the copy under its own provider or sign-in, which gives the conversation a route out of Amazon Bedrock.